**What instructions should I add to my prompt so Claude cites the passages I pass in as `search_result` blocks? I've been drafting something like "always reference your sources."**

You can skip that instruction. On the Claude API's Messages API, citing `search_result` blocks (your own content, labeled with a source and title) is automatic once citations are enabled with `"citations": {"enabled": true}`. Ask your question normally. The citations show up on the text blocks of the response that draw on your content. It works the same whether the blocks came back from a custom tool or were placed directly in the user message. One exception to know: a prompt that requests only JSON might produce few citations or none.